Repeated attach and detach requests for a Claude Tag Bundle get different responses. A Bundle is attached to a given Slack channel or workspace at most once, so attaching it a second time returns `200` with the existing Bundle target, the record of that attachment. Detaching it a second time returns `404`. Both requests are part of the Claude Tag API, which is in beta for Claude Enterprise organizations only.